**`platformOverrides` in Claude Desktop's `sessionStatusLine`**

`platformOverrides` is a member that Claude Desktop v4.16336.0 (2026-11-03) added to `sessionStatusLine`, the managed setting for the status line. It sets a different program for `win32`, `darwin` or `linux`. Devices on any system left out of it run the setting's own program. Older versions of Claude Desktop reject the entire `sessionStatusLine` setting when `platformOverrides` is present and show no status line, so administrators should add the member only after all devices are updated.